"Cannot find symbol," says the compiler. A volunteer is writing a Java tool for a genealogy society that uploads parish-record transcripts and asks Claude about them. She imported every class from one package, and one of the three imports will not resolve.

The classes live in two packages of the Claude Java SDK. `FileMetadata`, which describes an uploaded file, and `FileUploadParams`, which describes an upload, belong to the Files API and come from `com.anthropic.models.files`. `DocumentBlockParam`, the block that references a file from a message, comes from `com.anthropic.models.messages`.

```java
import com.anthropic.models.files.FileMetadata;
import com.anthropic.models.files.FileUploadParams;
import com.anthropic.models.messages.DocumentBlockParam;
import java.nio.file.Paths;
```

Moving the document block's import to the messages package fixes her build. She also confirms that the project is on Java SDK 2.56.0 or later, the version needed to use `client.files()` out of beta with no beta header.